Some Claude Agent SDK apps want one overall policy for how Claude uses tools, set at the start of a `query()` call or changed while a streaming session runs. The options range from standard behavior (`default`), denying calls that need approval (`dontAsk`), and auto-accepting file edits (`acceptEdits`) to bypassing permission checks (`bypassPermissions`, to be used with caution), planning (`plan`), and model-classified approvals (`auto`). The setting that selects among these six is the permission mode.